**Q: If there's a bad value in our managed `sandbox` settings, Claude Code just skips over it, doesn't it?**

It used to, but no longer. The changelog for Claude Code 2.1.345 records a breaking change that has been in effect since 2.1.283: managed `sandbox` settings that hold an invalid value aren't ignored anymore. Such a value can restrict commands, or it can stop Claude Code from starting.

To look for the problem, run:

```bash
claude doctor
```

It lists most such invalid values. The changelog says "most", so a clean report doesn't guarantee that every managed `sandbox` value is valid.